quote-build, the final step of Chain 1 (RFQ to quote) in the Claude for Manufacturing plugin, depends on cost history, and so does the bid/no-bid decision at the intake step. If the ERP is not connected, both degrade to document-based comparables. The skill's SKILL.md requires that the chain say so "rather than quietly producing weaker output."